**How many places can a Claude Tag setting for a Slack channel be defined? I'm trying to confirm our policy is really in effect.**

Three. A value can be set on the channel itself, on the channel's workspace, or in your Slack defaults, which are the organization-wide values set in claude.ai. You don't have to merge these by hand: the Claude Tag API (beta, Claude Enterprise organizations only) combines the levels and names the origin of each value. One channel might take its instructions from the Slack defaults, be turned off by its workspace, and set its own model. One caveat applies to a channel shared across Enterprise Grid workspaces, where Claude might use only your Slack defaults, whatever the API returns.